**Resumable Messages, fast mode and other features on Google-managed Claude**

Resumable Messages and fast mode are both supported on Claude Models on Google Cloud (Google managed), each with a condition. Resumable Messages is in beta, and fast mode works on supported models only. The Messages API, prompt caching, thinking, tool use, citations and structured outputs are supported as well. This list is partial: the Features overview names every feature, and each feature's page shows whether this Google-operated offering supports it.